**Desktop app logged out after a CLI login on another machine**

A person uses an app on a desktop, then logs in to the same app from a second computer. The desktop's refresh token can quit working as soon as the second login's code exchange happens, and its access token can stop a few minutes later. In signing in with Claude (beta), the cause is the rule for a new sign-in, which applies when both sign-ins carried `offline_access` and nothing beyond sign-in scopes.